Scaling technical operations, as Anthropic's Founder's Playbook describes it, is a Scale-stage challenge centered on everything built around the codebase. During the first three startup stages, technical work focused on the codebase itself. Now the company has to create the support infrastructure, documentation and reliability guarantees that signal maturity. Larger-scale customers and institutional buyers signing multi-year contracts want these before they will sign, the guide says, and they hold the company to them afterward.